**Long responses usually fit in one request**

A long piece of writing seldom has to be stitched together from several Claude API calls on Claude Opus 5.5, Claude Sonnet 5.5, Claude Fable 5.1 or Claude Haiku 5.5. A Claude Cookbook notebook from May 8, 2024 needed a second call to finish five stories because its output was capped at 4096 tokens per request. Current models allow as much as 128K output tokens, so a single call is normally enough, though a response can still be cut off. The setting to raise is `max_tokens`.